Database tuning was second nature to the backend engineer at an online wine shop, but instructing a language model was not. In May 2024 he was asked to have Claude write tasting notes from producer spec sheets, and his one-line instruction produced bland text that could describe any bottle.

The prompt generator suited someone who understood the task but not how to phrase it. Anthropic made this tool available in the Developer Console on May 10, 2024. It helped a developer guide Claude to generate high-quality prompts tailored to that developer's specific tasks, which meant Claude took part in writing the prompt itself.

The engineer could open the Developer Console at console.anthropic.com and use the prompt generator for his tasting-note task, then put the resulting prompt in place of his single line.